Nadia's legal-support app keeps case notes in a Python dictionary called `docs`, keyed by file name. She is letting Claude fetch them and has to decide what happens when a request names a note that isn't there.

In a tool built with the MCP Python SDK, she can check the input inside the function and raise an exception with a clear message. This read tool, written for version 1 of the SDK (`mcp` is the `FastMCP` server object), does so before returning anything:

```python
@mcp.tool(
    name="read_doc_contents",
    description="Read the contents of a document and return it as a string."
)
def read_document(
    doc_id: str = Field(description="Id of the document to read")
):
    if doc_id not in docs:
        raise ValueError(f"Doc with id {doc_id} not found")

    return docs[doc_id]
```

An unknown ID produces a `ValueError` that includes the ID. A valid one returns the stored text, `docs[doc_id]`.